The `/pdf-viewer:annotate` command in Anthropic's PDF Viewer plugin lists four annotation types under text markup: `highlight_text`, highlight, underline and strikethrough. Of the four, `highlight_text` is marked as preferred, and it finds the text in the document automatically. Text markup is one of the command's annotation categories, alongside comments, shapes, stamps and images.